# Incident Review: Cache Reads Vanished After a Model Swap on the Claude API

This illustrative review covers a service with two workloads: a short-prompt ticket tagger and a long-running research agent. Both were moved to a different Claude model by one configuration change.

**Observed.** The tagger's `cache_read_input_tokens` fell to zero and stayed there. The research agent showed one large spike in `cache_creation_input_tokens` per open conversation, then recovered.

**Investigation.** The platform in use supported cache diagnostics, so the team already sent a `diagnostics` object on each agent request, with `previous_message_id` set to `null` at first and to the prior response's `id` afterward. The `diagnostics` object in the response identifies where two requests diverged, which spared the team from capturing payloads. On a platform lacking the feature, comparing request payloads would have been the fallback.

**Cause, research agent.** Prompt caches are per-model. The swap landed mid-conversation, so every open conversation had to be written to cache again.

**Cause, tagger.** Its prompt was unchanged. Each model has its own minimum cacheable prefix, and this short prompt cleared the old model's threshold but not the new one's. The reverse also happens: a prompt that was too short to cache can begin caching after a move.

**Actions.**

1. Apply model changes between conversations, or on the first request after a compaction, where the cache is going to break anyway. The request that triggers the compaction does not qualify. The same timing applies to top-level `effort` changes.
2. Add a step to the model-change checklist: compare each short prompt's length with the new model's minimum cacheable prefix, then confirm the result from usage.